**Three Uses of `command -v` Compared**

The marketplace reference of the command-development skill (plugin-dev plugin, repository anthropics/claude-plugins-official) uses the shell test `command -v` to check whether a tool is installed. Its example Claude Code slash commands apply that test in three situations and respond differently in each.

| Situation | Tools in the example | Response when absent |
|---|---|---|
| Required tool | git, jq, node | Report, link to installers, exit |
| Optional feature | gh, docker | For gh: warn and continue with less functionality |
| Platform alternatives | pbcopy, xclip, clip.exe | Try the next tool, then print a message |

Required tools are checked in a loop. Each tool for which `if ! command -v $tool > /dev/null` holds is appended to `MISSING_DEPS`, and when `[ -n "$MISSING_DEPS" ]` is true the command lists the missing dependencies, shows installation links and exits.

Optional tools are handled by graceful degradation. A `FEATURES` string gains "github" when `gh` is found and "docker" when `docker` is found. If `echo "$FEATURES" | grep -q "github"` fails, the command warns that the GitHub CLI is not installed, suggests installing `gh` for full features and carries on.

Platform alternatives replace a single-platform call such as !`pbcopy < file.txt`, which the reference labels bad because it is macOS-specific. The order is `pbcopy < file.txt`, then `xclip -selection clipboard < file.txt`, then `cat file.txt | clip.exe`, and finally the message "Clipboard not available on this platform".

The reference also recommends recording the split between required and optional tools in an HTML comment:

```markdown
<!--
DEPENDENCIES:
  Required:
  - git 2.0+: Version control
  - jq 1.6+: JSON processing

  Optional:
  - gh: GitHub CLI (for PR operations)
  - docker: Container operations (for containerized tests)

  Feature availability depends on installed tools.
-->
```